**What to install before updating a spread and drafting a credit memo with Claude**

Two stages of a credit review with Claude take place inside Excel and Word: editing cells in the underwriting workbook and drafting the memo for committee. Each stage relies on its own add-in. Updates to the workbook go through Claude for Excel, and memo drafts go through Claude for Word. An analyst who plans to carry a deal from Claude's initial brief all the way to a drafted memo should have both add-ins installed beforehand.